A slow proxy in front of an OTLP collector can make span exports from the Claude API fail. If the TLS handshake takes longer than 5 seconds, or the response headers take longer than 5 seconds, the endpoint has missed a per-request deadline. A resend, such as the uncompressed copy sent after a rejected gzip request, gets no fresh allowance, because one 10-second total covers the delivery including the resend. These values are the delivery timeouts for OpenTelemetry destinations.